**How to turn a stack of supplier catalogs into a workbook and deck with Claude Opus 5**

Suppose a purchasing team holds many supplier catalogs, some with charts and diagrams, and wants a comparison spreadsheet plus slides for a meeting. This procedure uses Claude Opus 5.

**Load the material.** The context window is the amount of text and other input that the model can hold at once. On Claude Opus 5 it is 1M tokens, and that figure is both the default and the maximum. Instruction following, tool calling, and reasoning remain consistent across the whole window, which matters when the formatting rules and the catalogs share one long context. Material that exceeds 1M tokens does not fit.

**Equip the model for the visual pages.** Give Claude Opus 5 tools with which it can analyze an image iteratively, crop it, and visually verify its work. Its vision performance peaks with such tools. If a chart is being read poorly, try tools before relying on more thinking, because tool use is the more cost-effective lever for vision tasks compared with thinking alone.

**Describe the deliverables.** Claude Opus 5 can both generate and work with complex spreadsheets that have multiple sheets and non-trivial formulas, and it produces well-structured slide decks. Any specific style or template that the files must follow belongs in the prompt. For example:

```text
Build a workbook with one sheet per supplier and a summary sheet whose
totals are formulas. Then build a slide deck that follows the attached
template, including its title slide and section order.
```

If the purchasing team has a house style for its workbooks as well, state it in the same message.